# Lazy consensus in MCP group governance

The Model Context Protocol (MCP) community has two kinds of collaborative group. Working Groups (WGs) produce concrete deliverables such as SEPs, implementations and code. Interest Groups (IGs) hold discussions to identify problems and gather requirements, and they make no binding decisions. SEP-2149, "MCP Group Governance and Charter Template", set the rules for both. It is a Process SEP created on 2025-01-15, and its Final status means that it is kept as a historical record of the design as accepted.

SEP-2149 makes lazy consensus the default decision method for MCP groups. Lazy consensus runs on an announcement and a deadline, and it leaves room to block a decision over a substantive concern. The SEP gives four reasons for this choice:

1. Routine matters get decided efficiently.
2. Groups carry a lighter meeting burden.
3. The announcement/deadline structure documents each decision.
4. Blocking rights are preserved for substantive concerns.

The first two reasons concern cost, and the last two concern what the group retains while saving that cost: a record of the decision and a way to object. Voting still exists under SEP-2149, but it is reserved for decisions that are contested or high-impact.

The charter template in the same SEP has an outside ancestor. It was adapted from Kubernetes governance structures and then tailored to the needs specific to MCP, which had been identified through community interviews. Those interviews and other feedback reported inconsistent decision-making, with different groups following different norms and a decision from one meeting sometimes contradicted in another.

Because later changes are not reflected in a Final SEP, the current MCP specification and its changelog hold the authoritative requirements.